**List RBAC Groups and Get RBAC Group (Claude API, beta)**

List RBAC Groups and Get RBAC Group are the two read endpoints for RBAC (role-based access control) Groups among the Claude API's beta organization endpoints. The first lists the RBAC Groups in the Claude Enterprise tenant. The second retrieves a single group by ID, which goes in the path as `rbac_group_id`. Both are `GET` requests under `/v1/organizations/rbac_groups`.

```http
GET /v1/organizations/rbac_groups
GET /v1/organizations/rbac_groups/{rbac_group_id}
```